**What "Domain memberships" shows and how to export it**

"Domain memberships" is a view in the Domains section of Claude and Claude Console organization settings. It shows the existing Claude and Console accounts associated with an organization's verified domains. The information can be reviewed directly or downloaded, and two download formats are offered: CSV and JSON. In Claude, the view is under Organization and access; in Console, it is under Identity and access.